**Looping over listed Skills in Python**

To show one line per Agent Skill (a unit of specialized expertise for Claude), a Python script needs to know where the list response keeps its items and what the fields are called. With the Claude Python SDK, the identifier comes from `id`, and the name for display comes from `display_name`. The collection to iterate is the response's `data` attribute.

```python
skills = client.skills.list(source="anthropic")

for skill in skills.data:
    print(f"{skill.id}: {skill.display_name}")
```

This excerpt calls the Skills API and expects `client` to exist already.